**Q:** An admin created a tag named "Client matter" for our Claude Enterprise projects. Do I pass that with the space and capital, or is there an ID somewhere?

**A:** Pass the tag key, which you derive from the name. Find the tag's name on the tags page (claude.ai/admin-settings/tags) under **Organization settings** in claude.ai, make it lowercase, and put an underscore in place of each space. **Cost code** becomes `cost_code`, so **Client matter** becomes `client_matter`. In a Usage and Cost Analytics API report by project tag (beta, Claude Enterprise only), the key goes inside the brackets of the group-by value, and `claude_project` stays as written. As a Python SDK argument:

```python
group_by=["tags.claude_project[client_matter]"]
```